`ZoomVideoSDKErrors` is the return type of five methods on `IZoomVideoSDKRecordingHelper`, the Zoom Video SDK's cloud recording interface on Windows: `canStartRecording()`, `startCloudRecording()`, `stopCloudRecording()`, `pauseCloudRecording()` and `resumeCloudRecording()`. Code detects success by comparing the value with `ZoomVideoSDKErrors_Success`. The partner-built Zoom plugin in Anthropic's `knowledge-work-plugins` repository does so like this, with `m_recordingHelper` holding the helper pointer:

```cpp
ZoomVideoSDKErrors err = m_recordingHelper->pauseCloudRecording();
if (err == ZoomVideoSDKErrors_Success) {
    std::cout << "Recording paused" << std::endl;
    return true;
}
return false;
```